In a recruiting assistant on `claude-opus-5-6`, the custom tool `score_portfolios` runs for minutes, so the application answers it with a `tool_result` marked `status: "running"`. Claude then calls `wait`. The developer dislikes leaving a call unanswered and considers marking the `wait` call "running" too.

Async tools on the Messages API don't allow that: a call to the wait tool can't itself be async. The application leaves the `wait` call unanswered, with no request open, until scoring finishes. It then sends both results in one `user` message:

```json
{ "role": "user", "content": [
  { "type": "tool_result", "tool_use_id": "toolu_02", "content": "A result arrived." },
  { "type": "tool_result", "tool_use_id": "toolu_01", "content": "12 portfolios scored." }
] }
```

Calls to server tools and to tools of the MCP connector can't be async either. Only a custom tool that the request defines qualifies.